To make an SSO-requiring GitHub organization's private repositories visible in Claude, the Claude app needs authorization for that organization (SSO stands for single sign-on). The button label beside the organization tells you who can give it. "Grant" means that you can click and authorize it yourself. "Request" means that you lack permission, so an admin of the GitHub organization has to approve from its OAuth application policy settings. Both labels appear under Organization access in the Claude entry at github.com/settings/applications.